Unchanged plugin files sometimes need scanning again, for instance after a scan that did not finish. Two paths lead there: a retry that claude.ai may offer, or storing those files once more as a new version, which is scanned separately and is possible by upload for an organization-owned plugin in a `manual` marketplace. Support is the fallback if both are closed. Fetching the version will not trigger anything, and the Claude Plugins API has no rescan request.